**Garbled or wrong-language transcripts in Claude Code**

When spoken prompts in Claude Code come out garbled or in the wrong language, check whether the language you are speaking matches the one that voice dictation expects. Unless you have changed it, that language is English. A developer who dictates in Spanish, for example, needs to switch the setting before speaking. The fix is to open `/config`, choose the dictation language there, and then dictate.